`mcp-server.truegradient.ai` is the address reached by the Truegradient connection, one of the components bundled in a Claude marketplace plugin for planning questions. Using that plugin depends on having the TrueGradient connector, and Claude's connector directory is where the connector is published. The plugin with this requirement is TrueGradient Planning Analysis.